**I'd like to try my Rust MCP client against a fake Claude endpoint running on my laptop. Do I have to edit the URL in the code and recompile every time?**

No edit is needed. The Rust client in the Model Context Protocol (MCP) "Build an MCP client" tutorial (docs version 2026-07-28) reads the `ANTHROPIC_BASE_URL` environment variable, which overrides the API base URL so that the client can point at a local stand-in. When the variable is unset, the client falls back to its `ANTHROPIC_API_BASE` constant:

```rust
let base_url =
    std::env::var("ANTHROPIC_BASE_URL").unwrap_or_else(|_| ANTHROPIC_API_BASE.to_string());
```

This lookup is in `request_model`, the helper that calls Claude. It trims any trailing slash from the base URL and appends `/v1/messages`, so your stand-in should accept POST requests on that path. `ANTHROPIC_API_KEY` must still be set, because the helper fails without it.